**Q: I'm new to the idea of workers governing a piece of software. With Ask Aya, what kinds of decisions do the nannies and cleaners really get a say in?**

A: Alistair Stephenson, Chief Strategy and Impact Officer at the National Domestic Workers Alliance (NDWA), named four areas in his conversation with Anthropic. Workers help set the red lines for Ask Aya, the support tool NDWA built on Claude. They help test its responses and shape its tone. They also help decide whether the tool is useful in the real moments they face on the job. Stephenson said worker governance is central to Ask Aya because of NDWA's "dignity-driven AI" approach, which asks whose life and work a technology can improve and who gets to decide.